**How long a Claude Code sign-in to Claude for Government lasts**

Thirty days is the upper limit for a Claude Code sign-in to Claude for Government (early access). Several events can cut it shorter: an administrator signing the user out, deactivation of the account, or hitting one of two limits the organization sets, named Session idle timeout and Maximum session length. Once Claude Code requests a fresh sign-in, the command to enter at its prompt is:

```text
/login
```